**Q: I assumed an MCP elicitation result was just accepted or rejected, so I modeled it as a boolean. Does the TypeScript Agent SDK's result hook match that?**

It doesn't, because there are three outcomes. The `ElicitationResult` hook receives an `ElicitationResultHookInput` whose required `action` field is `"accept"`, `"decline"` or `"cancel"`. A boolean would merge the last two. The other required field specific to this event is the string `mcp_server_name`. Optional fields are `elicitation_id`, `mode` (`"form"` or `"url"`) and `content`, a `Record<string, unknown>`. Since `content` is optional in the type, test for it before reading values.

```typescript
type ElicitationResultHookInput = BaseHookInput & {
  hook_event_name: "ElicitationResult";
  mcp_server_name: string;
  elicitation_id?: string;
  mode?: "form" | "url";
  action: "accept" | "decline" | "cancel";
  content?: Record<string, unknown>;
};
```